A sign-in connection, in the Sign in with Claude beta on Claude Platform, is the record of a lasting link between an app and a user's Claude account. Once the user has signed in, the connection lets the app obtain new ID tokens without asking the user to sign in again. Either side can end the connection: the app's developer or the user does so by unlinking the app.